The Claude Code Managed Settings API, in beta, governs four things: whether Claude Code managed settings apply organization-wide or by group, the order of the groups, each group's settings, and the default settings for everyone else. An Enterprise Admin API key reads them with the `read:claude_code_managed_settings` scope and changes them with `write:claude_code_managed_settings`. The reach of both scopes ends at the organization in which the key was created.